Which bug goes first? A delivery-fleet dispatch agent on Claude Fable 5.2 truncates history, trims old tool results and re-renders its system prompt, and its maintainer has been sorting the tickets by how easy they look. All three edits break preserved thinking, the Claude API check that ties each `thinking` block to the system prompt, tools and messages before it.

A preserved-thinking migration report sorts such causes by how much reasoning they cost. Its causes table is captioned "ranked by reasoning lost" and has these required columns:

`Pattern | Site (file:line) | Traffic class | Deliberate? | Conversations affected | First-break turn | Reasoning lost (turns)`

Each edit gets a row that points to its place in the code and says whether it was intentional. The cause that costs the dispatcher the most turns of reasoning lands at the top.